Hana's agent reads dozens of product manuals to draft a comparison report. On a 200K context window, the Claude API rejects a request partway through and the job ends unfinished. She wants the history condensed shortly before that point.

Compaction fits: the API summarizes the conversation at a token threshold, and the agent continues from the summary. It is configured as an entry in the `edits` list of `context_management`, together with the beta `compact-2026-01-12`. In Python:

```python
betas=["compact-2026-01-12"],
context_management={
    "edits": [
        {
            "type": "compact_20260112",
            "trigger": {"type": "input_tokens", "value": 180_000},
        }
    ]
},
```

The entry's `type` names the edit. The `trigger` has its own `type`, `input_tokens`, and a `value` that sets the threshold, here 180,000 tokens; the minimum is 50K. When compaction fires, Hana's code sends the returned block back as `{"type": "compaction", "content": block.content}`.